Someone who works with Chilean public procurement and wants to do that work inside Claude needs several things together: a way to find and assess Mercado Público tenders, quote from the bases (tender documents), consult the document assistant KIM, and look up purchase orders and market prices. The Claude marketplace lists a plugin covering these tasks, and its name is Masnet.